Claude Opus 5.6 launched on December 21, 2026, and was listed with the status Active (latest). Its retirement is given as "not sooner than December 21, 2027", one year after the release date. That wording sets the earliest point at which retirement could happen and does not announce a retirement on that day. The model's Claude API ID is `claude-opus-5-6`.